Saving quota and keeping a campaign visually consistent are the two reasons Anthropic's Small Business plugin gives for reusing designs. A resize takes only a fraction of the quota that generating a fresh asset would, so a design the owner has already approved is resized for each additional placement. The plugin calls this repurposing, and it is how the social-content-engine skill spreads a single approved design across channels.